**How to build a faithful fake Claude response for offline unit tests**

A Python project that evaluates Claude through an official OpenAI SDK relies on Anthropic's OpenAI SDK compatibility layer, a feature intended primarily for testing and comparing models rather than for production. Unit tests often replace the network call with a hand-written fake. The fake is useful only if it contains nothing that the Claude API would never return.

1. **Write exactly one choice.** The `choices[]` array always has a length of 1, so a fake with two or three alternatives tests a path that cannot occur.
2. **Fill the message.** Both `choices[].message.role` and `choices[].message.content` are fully supported. The first names the author and the second holds Claude's text.
3. **Add a second fake for tool use.** Claude's tool calls arrive in the fully supported `choices[].message.tool_calls`, so an agent loop deserves a case where that field is populated.
4. **Include the metadata.** Give values to `id`, `object`, `created`, `model`, `choices[].index` and `choices[].finish_reason`, since the layer supports all six.
5. **Supply three token counts and no breakdowns.** Populate `prompt_tokens`, `completion_tokens` and `total_tokens` in `usage`. Leave `prompt_tokens_details` and `completion_tokens_details` without data, because both are always empty.

A small guard keeps later edits honest. It takes the fake as a dictionary:

```python
def check_fake(fake):
    assert len(fake["choices"]) == 1
    for key in ("id", "object", "created", "model"):
        assert key in fake
    usage = fake["usage"]
    for key in ("prompt_tokens", "completion_tokens", "total_tokens"):
        assert key in usage
    assert not usage.get("prompt_tokens_details")
    assert not usage.get("completion_tokens_details")
```

Fakes copied from earlier OpenAI traffic need the most attention. If one carries several choices or a filled token breakdown, trim it before using it to stand in for Claude.